**`scheduled_at` in a scheduled run's `trigger_context`**

`scheduled_at` appears on Managed Agents deployment runs (beta, Claude API) whose `trigger_context` has `type: "schedule"`. It is the UTC instant at which the deployment's cron expression matched in the configured timezone, taken before jitter is applied. The API records at most one run for each pair of `deployment_id` and `scheduled_at`.

```json
"trigger_context": {
  "type": "schedule",
  "scheduled_at": "2019-12-27T18:11:19.117Z"
}
```